**Our identity provider's source-IP allowlist rejects Anthropic, and we never gave it a route on the MCP tunnel. How does the connector get added in Claude Enterprise?**

Use the separate OAuth sign-in setup for MCP tunnels. It takes the place of the standard steps in which an Owner adds a custom connector under **Organization settings > Connectors** in claude.ai.

This path applies when two things are true. The OAuth authorization server is inside your network or its source-IP allowlist blocks Anthropic, and that authorization server has no route on the tunnel. Your setup meets both conditions. An authorization server that does have a route is handled differently: without split metadata you set the **Tunnel OAuth configuration**, and with split metadata you check `authorization_servers` in the MCP server's `/.well-known/oauth-protected-resource`.